`destroy_*(handle)` and `list_*()` are two optional cleanup tools that SEP-2567 (created 2026-03-11) suggests for Model Context Protocol (MCP) servers using state handles, the IDs that creation tools return to name server-held state. A `destroy_*(handle)` tool lets models release resources. A `list_*()` tool lets a model recover after it has lost track of what it created. Neither one is required, and a server can use the handle pattern without them.